**Why is a leaked MCP tunnel private key such a big deal?**

*We use an MCP tunnel in Claude Enterprise. If someone copied credentials off our tunnel stack, what could they actually do, and what is the overall fix?*

The dangerous combination is the tunnel's connect token plus a certificate's private key from your tunnel stack, the software you run in your own clusters or hosts. An intruder holding both can run a proxy that Anthropic trusts, and that proxy can read your organization's requests.

The compromise response deals with this by shutting the tunnel down and replacing it. An Owner archives the tunnel, the engineer stops the stack, and the connectors are added again afterward with new URLs.